Arghya Bhattacharya, co-founder and CTO of the legal-tech nonprofit Adalat AI, named privacy as one reason the organization picked Claude. "We chose Claude in part because Anthropic's approach to data handling and privacy aligned with the trust standards we need to maintain with our government and judicial partners," he said in Anthropic's case study. He also observed that in Adalat AI's field, "institutional trust compounds slowly and collapses quickly."